"Can we delete the login form now?" asks a product manager at a campus parking permit service, after sign-up from its Claude connector starts working. The answer is no. Some people who add a connector never see Claude's dialog box that offers **Continue with Claude**, and the login page has to keep working for them.

With signing in with Claude (in beta, so behavior can change), the authorization server shows its login page when the person is logged out and Claude's request arrives without the parameter `idp_hint=claude`. Two paths lead on from that page. Clicking its Claude button makes the server send its sign-in request to `auth.claude.com`, which asks who the person is. Logging in any other way skips to the permission screen, where the person allows an OAuth client such as Claude to access their account.